Claude Fable 5.2 has a rate limit that is separate from the one for Claude Opus 5.5. Its token limits are also lower than those of Claude Opus 5.5 at each tier. A team migrating Messages API code from `claude-opus-5-5` to `claude-fable-5-2` should therefore look up its rate limits for the new model before any production traffic is moved across.